The message box in Chat and Cowork changed in Claude Desktop v18.35363.2 (2026-12-04) for third-party deployments. In an open chat or task, the model picker moved to a row under the box. In a Cowork task, that same row also held the folder picker and the permission picker.